**"Applied balance" on a Claude API invoice**

"Applied balance" is a line on a Claude API invoice showing that a balance already on the account was automatically applied to that invoice, which reduces the amount due. When the line shows a negative number, it represents credit being used. It isn't a new charge, and it isn't a discount on the usage being billed.